Assignments fully personalized to an individual student's ability, prior knowledge and engagement patterns were something one education company envisioned Claude in Amazon Bedrock helping to generate. Its team was also working on inquiry-based learning support, with AI scaffolding open-ended questions and practical tasks in line with proven educational frameworks. The company was Dolly, whose CTO Owen Morgan said, "Next, we're focusing on personalized learning at scale."